Halfway through building a study aid for nursing students, Aiko has a lecture handout encoded as base64 text in a variable. What she lacks is the exact structure that tells Claude this long string is a file to read. The Claude API's PDF document block supplies it. In Python, the block is a dictionary that sits in a message's `content` list:

```python
{"type": "document", "source": {"type": "base64", "media_type": "application/pdf", "data": base64_string}}
```

Two `type` keys appear, and they mean different things. The outer one, `"document"`, names the kind of content block. The inner one, `"base64"`, lives inside `source` and describes how the file is encoded. The `media_type` value `"application/pdf"` identifies the file as a PDF, and `data` holds `base64_string`, the encoded handout. Aiko adds a text block with her question after it and sends the message with the Anthropic Python SDK.